# How to make a User a workspace admin with curl

This procedure uses Update Workspace Member, a beta organization endpoint of the Claude API, to give a User the role `workspace_admin` in a Workspace.

**1. Set three shell variables.** Put the ID of the Workspace in `WORKSPACE_ID`, the ID of the User in `USER_ID`, and your key in `ANTHROPIC_API_KEY`.

**2. Send the request.**

```bash
curl https://api.anthropic.com/v1/organizations/workspaces/$WORKSPACE_ID/members/$USER_ID \
    -H 'Content-Type: application/json' \
    -H 'anthropic-version: 2026-10-21' \
    -H "Authorization: Bearer $ANTHROPIC_API_KEY" \
    -d '{
          "workspace_role": "workspace_admin"
        }'
```

The command sends three headers. `Content-Type: application/json` declares that the body is JSON. `Authorization: Bearer $ANTHROPIC_API_KEY` authenticates the call, and it sits in double quotes so that the shell expands the variable. The `anthropic-version` header is a string that this endpoint treats as optional, and here it carries `2026-10-21`. No `-X POST` flag appears because curl uses POST whenever `-d` supplies a body.

**3. Read the reply.** The endpoint answers with a `BetaWorkspaceMember` object. A sample 200 response is:

```json
{
  "type": "workspace_member",
  "user_id": "user_01WxYzAbCdEfGhJkMnPqRsTu",
  "workspace_id": "wrkspc_01AbCdEfGhJkLmNpQrStUvWx",
  "workspace_role": "workspace_admin"
}
```

Compare `user_id` and `workspace_id` with the values that you put in the URL, and check that `workspace_role` reads `"workspace_admin"`.